An API key with no workspace scope can be directed to a specific workspace in the Anthropic Terraform provider by putting that workspace's `wrkspc_...` ID in the provider block, and the key then operates there. Credentials meant for a different workspace cause the provider to halt. With any other kind of organization-level credential, the value should be left out. The argument in question is `workspace_id`.